**Q: I'm a PM who just started with Claude Cowork. Is there a plugin for my kind of work, and does it help with sorting through user research?**

Look at the Product Management plugin. It helps you write feature specs, plan roadmaps, synthesize user research faster, keep stakeholders updated, and stay ahead of the competitive landscape. For research in particular, it ships with the `/synthesize-research` skill and other discovery skills. These come already structured to cluster raw signal into themes and rank those themes, so you have a starting point instead of a blank prompt. If your admin manages plugins, it may not be available to you yet.